Outer mTLS and inner TLS are the two TLS layers of an MCP tunnel on Claude Platform (research preview). Outer mTLS covers the hop from the Anthropic back end to the tunnel edge, the Cloudflare servers at the far end of your outbound connection. Inner TLS has a longer reach. It is a second handshake, carried inside the tunnel's plaintext WebSocket stream, that starts at Anthropic's back end and terminates at the proxy, the routing container in your network.